**Anything in Anthropic's Python library that executes Claude's tool calls for me?**

Yes, the tool runner. The Anthropic Python SDK exposes it in the beta namespace as `client.beta.messages.tool_runner`. Decorate your functions with `@beta_tool`, which builds each tool's schema from its signature and docstring, and list them in `tools`. Iterating over the runner handles the tool calls automatically:

```python
from anthropic import Anthropic, beta_tool

client = Anthropic()


@beta_tool
def get_weather(location: str) -> str:
    """Get the weather for a given location.

    Args:
        location: The city and state, for example, San Francisco, CA
    """
    return "Sunny, 68°F"


runner = client.beta.messages.tool_runner(
    max_tokens=1024,
    model="claude-opus-5-6",
    tools=[get_weather],
    messages=[
        {"role": "user", "content": "What is the weather in SF?"},
    ],
)
for message in runner:
    print(message)
```

Alongside `tools`, the call passes `max_tokens`, `model` and `messages`.